A solar developer has a backlog of land-use agreements and needs spending approval before summarizing them with Claude Opus 5.6. The engineer's first draft scales a figure published for sublease agreements, which these are not.

A small trial on the company's own files gives a better number, since output length shifts between documents and even between runs. The procedure on the Claude API has four steps:

1. Summarize a few of the actual agreements.
2. For each response, multiply its token counts by the model's rates on the Pricing page. Opus 5.6 shares Claude Opus 5.5's prices: $4.00 USD per million input tokens and $20.00 USD per million output tokens.
3. Average the cost across the trial documents.
4. Multiply that average by the number of agreements in the backlog.